**We were going to delete our exported Access Transparency events after each verification pass, since the Activity Feed has them anyway. Bad idea?**

Hold on to them. Exported events are valid input to `axt-verify events FILE`, which can prove at any later date that your copies are still committed in the transparency log (beta) under its current checkpoint, the log's latest signed statement.

They serve a second purpose too. `events FILE` never re-reads the feed, and the scheduled `run` command re-reads only a 7-day window by default. To catch an older event that was removed from or rewritten on the feed, you re-export that range and compare it with a reference, and the export you kept is that reference.